# Briefing: defenses built on the plaintiff's own conduct

Several baseline templates in the claim-chart skill of Anthropic's claude-for-legal repository (litigation-legal plugin) examine what the plaintiff did or failed to do. This briefing summarizes five of them.

**Comparative fault and contributory negligence.** The template marks this defense as jurisdiction-dependent. Its elements are the plaintiff's own negligent conduct, proximate cause of the plaintiff's own injury and, in comparative regimes, apportionment of fault. The effect depends on the jurisdiction's regime, which may be pure comparative, modified comparative with a 50% or 51% bar, or pure contributory. The template lists Alabama, Maryland, North Carolina, Virginia and D.C. as pure contributory jurisdictions, where the defense is a complete bar.

**Assumption of risk.** The plaintiff had actual knowledge of the risk and voluntarily accepted it, and the injury resulted from that risk.

**Failure to mitigate damages.** The plaintiff could have reduced damages by reasonable effort and did not make that effort. The third element is a quantity: the amount by which damages could have been reduced.

**Unclean hands.** This equitable defense requires inequitable or wrongful conduct by the plaintiff. That conduct must relate directly to the subject of the claim, and the defendant must have been prejudiced.

**Failure to exhaust administrative remedies.** Here the omission is procedural. A statute or regulation requires exhaustion, the plaintiff left the required administrative process incomplete, and no recognized exception applies. Futility and irreparable harm are the exceptions that the template names as examples.

All five lists have three elements, although the third element of comparative fault applies only in comparative regimes. Of the five, only comparative fault carries a written jurisdiction caveat in the library.